A team lead at a market research agency is choosing training for two developers. One maintains an app that began by sending Claude a single survey report and now sends a dozen. The other runs an interview-analysis agent whose conversations stretch longer every month.

Both belong in the Claude Academy course on giving Claude the right context. It is meant for developers whose requests are growing toward the limit of Claude's context window, the space that holds documents, search results and conversation turns as tokens. An app sending more and more files and an agent with ever longer conversations are the two typical cases.

Each developer should have made a first request already. The one with the agent also needs to know tool calls and the agent loop, which Claude Platform 101 teaches.